A restaurant manager texts her ordering assistant four short messages in a row and gets four separate replies. Later, a background process dies halfway through a supplier request, and the request is never handled. She sends both complaints to the developer.

Two practices in Anthropic's guide "Building always-on agents" (November 13, 2026) cover them. Both concern the event inbox, a durable list of events, and the worker that reads it and starts runs. First, the inbox should be the source of truth: when woken, the worker should first pull the latest events from the inbox. That way, if a worker dies mid-run, a new one can pick up the same event and retry. Second, the worker should batch pending events together. If a user sends several messages in a row, the worker can merge them into a single run, so the agent only needs to reply once.